**`/claude-api` with a guide URL**

`/claude-api` accepts a plain-language request inside Claude Code, and it can be pointed at the Claude Opus 5.6 prompting guide to update an application's prompts:

```text
/claude-api update my prompts for claude-opus-5-6 using https://platform.claude.com/docs/en/build-with-claude/prompt-engineering/prompting-claude-opus-5-6. Only fix behavior that I confirm.
```

The request has three parts: the target model ID `claude-opus-5-6`, the URL of the guide to follow, and a closing instruction that restricts fixes to behavior the developer confirms.